**Q: My understanding is that I can trigger a Claude Code skill myself and don't have to wait for Claude to pick it up. Correct?**

Correct. A Claude Code skill, meaning a package of workflows, reference materials and best practices, can start in two ways. Claude can invoke it automatically when it is relevant, or you can invoke it directly by typing a slash followed by its name:

```
/skill-name
```

You also don't need to write every skill yourself. The skills reference of the claude-automation-recommender skill, in the claude-code-setup plugin, points out that some pre-built skills are available through official plugins. Those plugins are installed with `/plugin install`.